An office manager has two opposite complaints. In the facilities channel, Claude chimes in on messages it should leave alone. In the new events channel, Claude doesn't respond at all.

Each symptom has a different likely cause in Claude Tag. When Claude answers things it should ignore, it probably lacks clarity on its job or role in that channel. The fix is to give it a job in the channel instructions, the rules a person writes and Claude reads in every new thread. She selects Configure under any Claude reply, states the channel's purpose and what to pick up, and can add a line such as "Otherwise stay quiet unless tagged." Edits apply to new threads.

When Claude doesn't respond in a channel, it is likely not turned on there. For the events channel, she asks whoever manages Claude Tag to turn it on.